**Q: I broke my `~/.claude.json`. Does Claude Code keep old versions, and can I count on them being around forever?**

It keeps some, but not forever. When Claude Code rewrites `~/.claude.json`, it copies the earlier version into `~/.claude/backups/`. It retains the five newest copies, plus a copy of any version it couldn't parse.

These backups fall under automatic cleanup. Once they pass the `cleanupPeriodDays` cutoff (30 days by default), they are deleted, and that includes the last copy holding your configuration. You are left with a new copy of the current file only if it meets three conditions: it parses, it holds your configuration, and it is under 8 MiB. If your current file is broken, recover from `backups/` before the cutoff passes.